**Briefing: Task 3 of the initiating-coverage skill**

Anthropic's GitHub repository anthropics/financial-services includes an equity-research vertical plugin, and one of that plugin's skills is called initiating-coverage. Task 3 of the skill, Valuation Analysis, performs a comprehensive valuation by three routes: discounted cash flow (DCF), comparable companies and precedent transactions. Its step-by-step instructions are in `references/task3-valuation.md`.

**What it delivers.** The finished product is a valuation analysis of 4-6 pages plus Excel tabs, with five components:

- a DCF analysis with sensitivity tables
- a comparable companies analysis
- precedent transactions, if applicable
- a valuation football field
- a price target and recommendation

**What it depends on.** Task 3 is built on the financial model produced by Task 2, Financial Modeling. The instructions put the rule in capitals: "DO NOT START THIS TASK UNLESS TASK 2 IS COMPLETE". When Task 2 is unfinished, Claude is told to stop immediately and inform the user that Task 2 has to be completed first. Pressing ahead is ruled out, and so is creating placeholder valuations.

**Where the theory lives.** The Task 3 workflow file concentrates on execution. A companion file, `valuation-methodologies.md`, is the reference for DCF theory and formulas, the details of calculating the weighted average cost of capital (WACC), terminal value methods, and the theory behind comparable companies and precedent transactions.

The repository's README states that its agents draft analyst work product for review by a qualified professional, and that nothing in the repository constitutes investment, legal, tax or accounting advice.